A message typed but never sent in Claude Desktop on third-party (3P) can remain on the device, possibly with the files that were attached to it. Such drafts are stored alongside renderer-side UI state, which covers the window layout, recent folders, and preferences. The folders that hold both kinds of data are `IndexedDB/`, `Local Storage/`, and `Session Storage/` in the application-data directory.